**Someone shared a Claude plugin with me and it's switched off. How do I enable it, and why might Claude ask me to confirm?**

Find the plugin among your plugins, open it, and turn it on. That is the step for any shared plugin that arrives turned off on a Team or Enterprise plan. Claude asks you to confirm first when the plugin includes something that runs on your computer. A local MCP (Model Context Protocol) server is one example of such a component, and a hook is another.